For a garden-planning app, Claude is asked to point at each raised bed in a scanned plot sketch, and the developer needs to know what the returned numbers are measured against before drawing pins. They are pixel positions counted from `(0, 0)` at the top-left corner. The x value rises toward the right, and the y value rises toward the bottom.

Those pixels belong to the image Claude processes, meaning the upload after Claude has resized it to fit the model's native resolution. They match the developer's file directly only if no resize took place. Otherwise there are two routes. One is to resize the sketch beforehand to the size Claude would use, so positions map one-to-one. The other is to rescale afterward. For a 1075×1520 sketch, which a standard-tier model processes at 924×1307, in Python:

```python
x_original = x * 1075 / 924
y_original = y * 1520 / 1307
```